An extraction pipeline that relies on a schema needs a path for the rare response that doesn't fit it. With structured outputs or strict tool calls on models later than Claude 5.5, the Claude API can end such a response with a dedicated stop reason, the value that explains why a response stopped. Anthropic's guidance of December 21, 2026, was to add handling for it and update the SDK ahead of the model change. The value to handle is `schema_enforcement_failed`.